`directory_connector` is the object inside a Connector Request Block that describes the blocked connector, in the beta Connectors API for Claude Enterprise organizations. Its fields are `type` (always `directory_connector`), `id`, `name`, `description`, `directory_url` and `url`. Only `id` is set when the connector directory does not show the listing to the organization.